**Steering a Claude Haiku 4.5 executor toward the advisor on coding work**

The advisor tool (beta on the Messages API, header `advisor-tool-2026-03-01`, tool type `advisor_20260301`) lets a fast executor model consult a more capable advisor model in the middle of a generation. How often the executor asks for help depends partly on the executor itself. Claude Haiku 4.5 reads the default advisor guidance conservatively. On research and lookup tasks that restraint is correct, because the call rate stays suitably low. Coding is different: a consult early in the task reliably pays for itself, so an executor that holds back gives up quality.

Anthropic supplies a separate system prompt block for this case. It is intended for Haiku executors whose workload is predominantly coding or other write tasks, and it replaces the two standard suggested blocks (one on when to call the advisor, one on how to treat its advice) rather than sitting beside them.

Most of the Haiku block is the same timing and advice guidance, merged into a single piece of text. Two things are new. One paragraph sends the executor to the advisor for design, architecture and risk questions. The other is a checkpoint labeled "Hard rule", which demands an advisor call ahead of the first action that changes state.

The measured gain comes from an internal coding benchmark, where a close variant of the block lifted Haiku pass rates by roughly 7.5 percentage points compared with the tool's built-in default. That variant lacked the Hard rule's exemption for read-only commands, which was written in after the measurement, so the figure describes a near relative of the current wording.